Priya, a client service associate, is asked in the hallway to get her senior advisor ready for an upcoming review. She is unsure how much she has to find out before asking Claude for help.

The `pre-meeting` skill in Anthropic's Claude for Financial Advisors plugin has two required inputs: a household name and/or email address, and the timeframe the review covers, which is quarterly, annual or ad hoc. If either is missing, the skill tells Claude to ask for both before doing anything else. When the advisor doesn't care which timeframe applies, Claude is to default to quarterly.

Two other inputs are optional: the meeting date and time, and anything specific the advisor wants to cover. Claude asks about those only if they are ambiguous. Priya can therefore start with the household's name and the word "annual", without first tracking down the calendar entry.